Testers report that clicking the join button on Yuki's language-exchange site sometimes does nothing visible. She wants to catch the failure, branch on its cause in code and log a readable explanation.

Her site uses Zoom Meeting SDK Web Component View, whose API is Promise-based. The Component View skill in the partner-built Zoom plugin for Claude (anthropics/knowledge-work-plugins) handles join errors by wrapping `await client.join()` in try/catch. The caught error has two useful fields: `error.reason` contains the error code, and `error.message` contains the description.

```javascript
try {
  await client.join({
    // ... options
  });
} catch (error) {
  // error.reason contains error code
  // error.message contains description
  console.error('Join failed:', error.message);
}
```

Yuki can compare `error.reason` with codes such as `WRONG_MEETING_PASSWORD` to decide what to do, and use `error.message` when she needs the text describing what went wrong.